**Final summary step with a trimmed `tools` array** Our pipeline ends by sending Claude the whole history with only a `write_report` tool. Earlier steps used async tools, but every job has ended by then. Is the wait tool still needed in that last request?

It is. The Messages API rule depends on what `messages` contains. If the history includes a running result (a `tool_result` with `status: "running"`) or a late result (one sent afterward for the same call), the request must have an entry for the wait tool. Whether any call is still in progress makes no difference.

So the last request carries `write_report` plus this:

```json
{ "type": "wait_20261101", "name": "wait" }
```

Claude can call `wait` in any response while the tool is declared, so that step must be able to answer it too.